**`BetaGoogleManagedRetiredBucket`**

`BetaGoogleManagedRetiredBucket` is an object in the Claude API's beta Google-managed data controls, for Claude on Google Cloud's Agent Platform. It describes a storage bucket that a region has retired. Retirement comes with an obligation: until the time in `expires_at`, the customer must keep both the bucket and Anthropic's access to it as they were when the bucket passed verification.